**The `Claude-3p` application-data directory**

`Claude-3p` is the folder where Claude Desktop on third-party (3P) keeps its application data, apart from the directories of standard Claude Desktop.

| Platform | Application data |
| - | - |
| macOS | `~/Library/Application Support/Claude-3p/` |
| Windows | `%LOCALAPPDATA%\Claude-3p\` |
| Linux | `~/.config/Claude-3p/` |

A few locations in the user's home directory sit outside these directories, and standard Claude Desktop uses those locations too.